Five kinds of harm explain the top ratings when an enterprise evaluates an Agent Skill before approving it. Secrets end up in Git history and the context window if credentials are hardcoded. Data may be exfiltrated where network access patterns appear. Reach extends past the Skill when instructions reference MCP tools in the form `ServerName:tool_name`. Security controls can be bypassed through instruction manipulation, and bundled scripts execute with full environment access. The risk tier assessment rates all five of these indicators High concern.